The numbers don't match. A developer at an agricultural equipment maker counts hundreds of channels in Slack, but her coverage report, built on List Slack Channels in the Claude Tag API, shows a few dozen. She suspects a bug.

The short list is expected. The Claude Tag API (beta, for Claude Enterprise organizations only) knows a channel or workspace only once it is "set up", meaning that Claude Tag holds a settings record for it. Before that point, the channel has no ID in the API and appears in none of its lists.

The complete roster of a workspace's channels lives in Slack, not in the Claude Tag API. Her report therefore needs both systems: take the full channel list from Slack, take the set-up channels from the Claude Tag API, and match them on Slack's channel IDs to see which ones lack a record.